**Q: Why bother saying which criterion drives the outcome if the winner is the same anyway?**

The trade-study-report skill in the Claude for Manufacturing plugin tells Claude to name the criterion that a trade-study decision is actually sensitive to. Its reasoning is that some criteria can move over a wide range without changing the outcome, while one often decides everything. Knowing which one changes what reviewers need to discuss. In the skill's words, a decision that rests entirely on the cost weighting "is a different conversation from one that rests on manufacturability, even if both currently point to the same option."